**Reading a generated schema: lowercase names, integers, required list**

Three details stand out in this schema, generated by the Claude Go SDK for its beta tool runner, the helper that executes tools when Claude requests them:

```json
{
  "type": "object",
  "properties": {
    "a": { "type": "integer", "description": "First number" },
    "b": { "type": "integer", "description": "Second number" }
  },
  "required": ["a", "b"]
}
```

The property names `a` and `b` were copied from the tags `json:"a"` and `json:"b"`. The integer type reflects fields declared as Go `int`. Both names are in the final array because their `jsonschema:` tags include `required`. The struct behind it is `CalculateSumInput`.